Mei, a freelance data scientist, prefers typing an exact command to describing what she wants in a sentence. This week she has to tidy up training data, fine-tune a large language model (LLM) and then measure how it performs. The Hugging Face Skills plugin for Claude Code names a slash command for each of those jobs:

```
/hugging-face-datasets
/hugging-face-model-trainer
/hugging-face-evaluation
```

The first, /hugging-face-datasets, manages datasets. The second, /hugging-face-model-trainer, fine-tunes LLMs on cloud GPUs. The third, /hugging-face-evaluation, runs benchmarks. Mei would use the datasets command while preparing her data, the trainer command for the fine-tuning run, and the evaluation command when she wants benchmark results. The plugin also accepts natural language prompts, and it requires a Hugging Face account with an HF_TOKEN for authentication.